Two maintainers of a language-tutoring app on App Engine disagree about how Anthropic should recognize their backend. One prefers the service account's address because teammates can read it. The other prefers the long number because it cannot be reused.

A Workload Identity Federation rule can require both, and for Google Cloud it should. The federation rule sets the claims that a Google-signed identity token needs in order to be exchanged for a Claude API access token. Adding `claims.email` alongside `claims.sub` means the stable ID and the readable address must each match:

```json
"claims": {
  "sub": "104892101234567890123",
  "email": "inference-worker@my-project.iam.gserviceaccount.com"
}
```

Google never reuses the numeric ID, which protects the rule if the account is deleted and recreated under the same email. The app must request its token from the metadata server with `format=full` so that the `email` claim is present.